**Reviewer told me to make everything `required`, but some contacts have no phone number**

*I'm fairly new to Claude structured outputs. How can a field be required if the data isn't always there?*

"Required" means the key must appear, and its value can still be `null` if the type allows it. Making each property required and permitting `null` where the input might lack a value is good practice on any model, because it helps you avoid losing values:

```json
{
  "type": "object",
  "properties": {
    "name": { "type": "string" },
    "phone": { "type": ["string", "null"] }
  },
  "required": ["name", "phone"],
  "additionalProperties": false
}
```

Use the type list shown rather than OpenAPI's `nullable`, which returns a 400 error. One caution applies to Claude 5.5 and earlier models: properties that allow `null` count toward the limit on union types there, so keep track of how many you add.